Three tickets land on the developer of a coworking-space booking assistant built on the Claude API: the tool descriptions look bloated, the monthly bill is too high, and the front-desk kiosk answers slowly. The claude-api skill has a workflow for each.

- `prompt-audit` suits the first ticket. It reviews the prompt surface alone: prompts, skills and tool descriptions.
- `cost-optimize` suits the bill. It is the holistic pass over request shape, caching, loop structure, output, batching, effort and model.
- `latency-optimize` suits the kiosk, where response time and not spend is the constraint.

The first two tickets overlap, because `cost-optimize` runs the prompt audit as one sub-lever of input hygiene. The second and third can conflict: several cost levers add latency, batch processing above all, so the developer reports seconds beside dollars when both matter.